**Troubleshooting Claude Code Sessions**

**Claude doesn't seem to know the project's build commands or conventions.**
Check whether `/init` has been run. It should be your first command on a project. It has Claude scan the whole codebase for structure, dependencies, coding style and architecture, then record a summary in a file called CLAUDE.md. That file lists build commands, coding guidelines and project-specific patterns for Claude to follow.

**You want the project summary to pay attention to a particular area.**
The `/init` command accepts extra guidance. When you run it, add special directions that name the areas Claude should focus on.

**A rule you care about is missing from CLAUDE.md.**
You can add notes after the file has been generated. One way is to ask Claude in plain language:

```
Add "Always use descriptive variable names" to CLAUDE.md
```

The other way is to run `/memory`, which opens your CLAUDE.md files so that you can make the edit by hand.

**You wanted to discuss an approach, and you got code.**
Make planning a separate request. Ask Claude to think through the problem and produce a plan, and state explicitly that it should not write any code yet. That instruction keeps the reply on the approach and the steps needed. For example:

```
Plan how to add this feature. Do not write any code yet.
```

Request the implementation only after the plan is solid.

**The conversation is full of earlier work that no longer applies.**
Run `/clear`. This command removes the conversation history and resets the context.